A developer marks a Claude API request as customer-paid, Anthropic can't charge the customer, and the request is refused rather than charged to the developer. To serve the customer anyway, the developer can resend it with no `billing_policy` field, or with this body fragment, which makes the developer pay:

```json
{
  "billing_policy": { "bill_to": "self" }
}
```

Sending the field needs the beta header `user-profiles-billing-2026-10-01`, and an organization limited by Anthropic to billing customers can't pay this way. This is how refusals work in Linked billing (beta).